Submitting entries to photography contests, an agent stalls whenever a form's "Choose image" button opens a system dialog. The developer's patch fires simulated keystrokes at the dialog, and it fails often.

The `file_upload` member of Claude's browser use tool (`browser_toolset_20260801`) sets files directly on the `<input type="file">` element, which is more reliable than driving a native chooser. It is disabled by default. Its `target` must be an element reference:

```json
{
  "target": { "type": "ref", "ref": "ref_12" },
  "paths": ["/home/user/uploads/entry.jpg"],
  "tab_id": "tab-2"
}
```

Claude writes those paths while reading untrusted pages. Before adding `"configs": {"file_upload": {"enabled": true}}`, make sure the executor, the code that runs browser calls, resolves each path, following symlinks and `..` segments. It must accept nothing outside a dedicated, allowlisted upload directory that holds only the files meant for the task.